**After I switched my environment to `limited` networking, creating a session returns a 400. The agent definition hasn't changed, and it uses one MCP server. What broke?**

Check the environment's list of permitted hosts. Under `limited` networking, Claude Managed Agents (beta) compares the host of each Model Context Protocol (MCP) server that the agent declares with the environment's `allowed_hosts`. If a declared server's host is missing from that list, session creation is rejected with a 400 error.

There are two ways out. You can add the server's host to `allowed_hosts` so that it passes the check. Alternatively, set `allow_mcp_servers` to `true` in the environment's networking configuration, which disables this check. Both settings belong to the environment, so the agent definition can stay as it is.